Claude Duet uses the apps that you have already connected in Claude. These connections, called connectors, include Gmail, Google Calendar, Google Drive, Slack, QuickBooks, HubSpot, Docusign, and Calendly, among others. You manage access to them in your Claude settings. Claude Duet is a research preview of Claude that you message like a person, available by invitation on Pro, Max, and Ultra plans in the US, India, Indonesia, Brazil, and Japan.